Chargeback, invoice reconciliation and an organization's own business intelligence (BI) tools can all be fed with Claude token usage and USD cost data, Anthropic says. The stated aim is spend tracking that goes past the monthly bill, CSV exports and dashboards. That data comes from the Claude Enterprise Analytics API, whose usage and cost endpoints were in public beta as of May 7, 2026.